**When the end of the server log isn't enough**

An error in self-hosted Claude Managed Agents on Kubernetes may sit earlier than the tail of the server log. Searching the full log takes `--tail=-1` in place of the usual `--tail=20`:

```bash
kubectl -n cma-server logs -l anthropic.com/role=server --prefix --tail=-1
```

For the database migration's log, first capture the server's Deployment name in a shell variable, then use it in the same terminal:

```bash
server=$(kubectl -n cma-server get deployment -l anthropic.com/role=server -o jsonpath='{.items[*].metadata.name}')
kubectl -n cma-server logs job/$server-migrate
```

An empty `$server` is a sign to verify which cluster `kubectl` is pointed at.